`close-management` is the skill in Anthropic's Finance & Accounting plugin that deals with the month-end close: its checklist, task sequencing, dependencies, status tracking and common close activities by day. `audit-support`, another skill in the same plugin, covers control testing methodology for SOX 404 (Section 404 of the Sarbanes-Oxley Act), sample selection, documentation standards and deficiency classification.